**One computer use definition for Fable 5.2 or Mythos 5.2 across providers**

To control a computer with Claude Mythos 5.2 or Claude Fable 5.2 from code that moves between providers, two versions can be ruled out. The oldest of the three, `computer_20250124`, is refused by both models on all platforms. The middle one, `computer_20251124`, survives only on Amazon Bedrock and is refused elsewhere. What both models take in every place that offers computer use is `computer_toolset_20260801`.